The outbound check in `/oss-review`, a skill in Anthropic's claude-for-legal ip-legal plugin, runs when a user is preparing to open-source the team's own code. It confirms that the chosen outbound license, the one the code will be released under, is compatible with the license of every embedded dependency. The skill's example: you cannot release under MIT if you've embedded GPL code, because the combined work must be GPL.